Porting a script that prints every Workload Identity Federation (WIF) issuer from Python to another language raises the question of how later pages get loaded. The Python version below fetches them on demand as it iterates, and the `ant` CLI does likewise.

```python
client = anthropic.Anthropic()

for issuer in client.organization.federation.issuers.list():
    print(f"{issuer.id}: {issuer.name}")
```

In the other Anthropic SDKs, the same behavior comes from `auto_paging_each` in Ruby, `auto_pager()` in Rust, `autoPager()` in Java, `ListAutoPaging()` in Go, `pagingEachItem()` in PHP, `Paginate()` in C# and `for await` in TypeScript.